**How to pick the right Claude Haiku 4.5 model ID for your platform**

The string that identifies Claude Haiku 4.5 changes with the platform that serves it. Find your platform first, then copy the ID exactly.

1. **Claude API.** Use the pinned snapshot `claude-haiku-4-5-20251001`. The convenience alias `claude-haiku-4-5` also works and resolves to that snapshot.
2. **Amazon Bedrock.** Use `anthropic.claude-haiku-4-5`.
3. **Amazon Bedrock, `bedrock-runtime` endpoint** (the InvokeModel and Converse APIs). This endpoint takes a longer Bedrock-style ID: `global.anthropic.claude-haiku-4-5-20251001-v1:0`.
4. **Claude Platform on AWS.** Use the undated form, `claude-haiku-4-5`.
5. **Microsoft Foundry.** The ID is again `claude-haiku-4-5`.
6. **Claude Models on Google Cloud (Google managed).** An `@` separates the name from the date: `claude-haiku-4-5@20251001`.
7. **Claude Models on Google Cloud (Anthropic managed).** A hyphen separates them, as on the Claude API: `claude-haiku-4-5-20251001`.

Knowing the cloud vendor is therefore not enough. AWS has three options with three different IDs, and Google Cloud has two offerings whose IDs differ by one character.

If your application needs the limits and capabilities of Claude Haiku 4.5 in code, you can query them programmatically with the Models API.

Before wiring any of these IDs into a new project, note that Claude Haiku 4.5 has the status "Active (legacy)". It remains available, with retirement not sooner than October 15, 2026, and Claude Haiku 5.5 is the current Haiku model to consider.